**When a slow job never gets going**

Imagine that Claude calls your `run_tests` tool, and your code hits an error before the run begins. Or a fast lookup tool raises an exception while other tests are still in progress. If that error escapes, your Messages API async tool loop exits. Catch it and reply to that call with a `tool_result` block that is a `failed` result, then carry on. Anthropic's sample Python async loop works this way, but code copied from the "Build an async tool loop" tutorial needs the step added for each tool that you write.